An operations lead at a logistics firm has a call recorder that drops transcripts into the channel for a warehouse rollout. He wants notes and tickets to come out of those transcripts, and he asks what needs to be in place first.

With Claude Tag, the setup has two steps, in this order. First, he connects the tracker to the project channel where the recorder posts its transcripts. Second, he gives Claude Tag the job as a standing responsibility, meaning an instruction that Claude keeps applying to each new transcript. He should include ticket filing in that instruction only if the tracker connection in this channel can create tickets. For Claude to respond without a teammate tagging it, proactive replies (the Respond automatically setting) must be on for the channel, and the recorder's posts must tag Claude.